After replacing the known edits to earlier turns, a team migrating to Claude Opus 5.6 still needs to learn whether any slipped through, since Claude Opus 5.6 conversations must be append-only. An early run on Claude Opus 5.5 is possible yet incomplete: it leaves out MCP tool lists as well as progress updates, meaning thinking blocks that carry text between tool calls. To cover those gaps, the run belongs on Claude Opus 5.6 itself, and the procedure is the prefix check test.